A utility analyst keeps records of poles and cables as points and lines on a map. She needs to correct some entries, ask location-based questions, and then look at the outcome. The GIS Cloud MCP server, offered as a plugin in the Claude marketplace, gives Claude the abilities for this job. It lets Claude create and style maps and layers, and add, edit and query features, which are the individual items on a layer. It also lets Claude run spatial analysis and structured SQL over the user's data. Finally, Claude can render live interactive maps. The analyst describes each step in plain language: fix these pole records, query the ones in a given area, style the layer, show the map. Because GIS Cloud uses a propose-confirm model, she approves each write.